**Our company has a handful of internal plugins sitting in a Git repo. How do we get them in front of everyone on claude.ai?**

Sync the repository to your organization. In **Organization settings** on claude.ai, the page named **Plugins & skills** (some organizations see it as **Plugins**) accepts a GitHub or GitLab repository that holds your own plugins and distributes them from there. An Owner adds the repository, and the organization decides what availability the plugins have.

Members then look under **Customize > Plugins** to find them. Not every sidebar has the same label: a member whose sidebar shows **Plugins** instead of **Customize** opens **Plugins** and finds the synced plugins there.